**Q: I've run GPU inference for years but I'm new to AMD's tooling. In the AMD Skills plugin on the Claude marketplace, vLLM does the model serving and Hyperloom does the throughput tuning. Have I got that the right way round?**

Yes, that matches how the plugin is described. AMD Skills, which bundles AMD's verified Agent Skills into one plugin, pairs each of those tools with its own job. For serving large language models on AMD Instinct GPUs, the named tool is vLLM. For optimizing inference throughput, the named tool is Hyperloom. The marketplace listing puts it as "serve LLMs on AMD Instinct GPUs with vLLM, optimize inference throughput with Hyperloom."